`claude-lock.json`, the lockfile in the Sentry autofix quickstart (anthropics/claude-quickstarts), records the organization and workspace alongside the IDs of the Managed Agents resources. Because of that record, running `ant apply` under a different profile is refused instead of silently creating copies. The profile can be checked in advance:

```bash
ant auth status
```

When `ant apply` prints `refusing to apply`, the project's CLAUDE.md instructs Claude to show the user the reason before reaching for `--force`.